**Operating a self-hosted sandbox in Claude Managed Agents**

A self-hosted sandbox is the Claude Managed Agents (beta) option in which the agent's bash and file tool calls run on your own infrastructure, carried out by a program you run called a worker. Choosing it puts you in charge of the worker hosts. Four duties come with that role: hardening the sandbox image, controlling network egress, storing and rotating the environment key that the worker authenticates with, and keeping sessions isolated from one another. On Claude Platform on AWS and Claude Models on Google Cloud (Anthropic managed), platform credentials take the place of the environment key.